**Long web pages keep eating my agent's context. Is there a size cap for fetches, and does it cover PDFs too?**

There is a cap for text, but PDFs fall outside it. On the `web_fetch` tool override in Managed Agents, the optional `max_content_tokens` field sets the most tokens of fetched text content that one call may add to context. It is an int32 number and can also be null. Binary content such as a PDF is not subject to the limit.

```json
{
  "type": "agent_toolset_20260401",
  "configs": [
    {"name": "web_fetch", "max_content_tokens": 5000}
  ]
}
```

The 5000 is only a sample value. Add the entry to `tools` when calling the Claude API's beta `POST /v1/agents` endpoint with `anthropic-beta: managed-agents-2026-04-01`.